A lawyer reviewing a draft needs to know which citations have been checked. The Claude for Legal plugins signal this in three ways. If a research connector supplied the citation, it carries a tag naming its origin. With no research tool connected, a reviewer note placed above the deliverable states that sources weren't verified. Any citation drawn only from model knowledge receives the `[verify]` flag.